**How a host's marketplace rules combine with admin policy**

An application hosting Claude Agent SDK for TypeScript sessions can restrict marketplaces itself, within what an administrator has set. Blocked entries from the host are added on top of the admin's, whereas a host allowlist has no effect if admin policy already defines one. Release 0.3.282 introduced this. The host supplies both lists through `managedSettings`, using `blockedMarketplaces` for the blocklist and `strictKnownMarketplaces` for the allowlist.